**Q: My users keep asking "where did that come from?" If Claude answers from a web search, can I show them which page backs up which claim?**

Yes, through citations. A Claude API response that uses the built-in web search tool (type `web_search_20250305`) includes citation blocks, which hold text supporting Claude's statements. A citation gives you the specific text Claude relied on along with the URL of its source, so it is clear which piece of information came from which page. In your interface, show citations inline with the answer, including the source domain, page title, URL and quoted text. Your organization needs to enable the Web Search tool first, in the settings console at https://platform.claude.com/settings/capabilities.